**Can a single-request handler run outermost in any Anthropic SDK?**

*I want a tracing step on one call to run before the client's logger. I was told per-request middleware always goes last.*

That is true for every Anthropic SDK except C#. In the others, middleware added for one request goes after the client's middleware and is wrapped by it.

The C# SDK, where middleware is registered as handlers (`Handlers = [first, second]` at client creation), works differently. For a single request, you set a whole new list of handlers, and they run in the order of that list. Put the tracing handler first and the logger second, and the tracing handler wraps the logger: its "before" code runs first and its "after" code runs last. Reverse the two positions, and the logger is the outer layer.